The cold-start-interview skill of the commercial-legal plugin (anthropics/claude-for-legal) tells Claude to verify legal facts that a user states during setup. If an answer gives a rule citation, statute number, case name, deadline, threshold, jurisdiction or registration number that can be sanity-checked, the check happens before it is written into the configuration. A conflict with Claude's understanding or with pasted material is surfaced with a request to confirm and the tag `[premise flagged — verify]`. The skill's reason is that a wrong fact written into CLAUDE.md propagates into every future output.